`AnthropicVertex(project_id=project_id, region=region)` builds a Python client for Claude Models on Google Cloud (Google managed). Setting `region` to `"global"` selects the global endpoint:

```python
from anthropic import AnthropicVertex

project_id = "MY_PROJECT_ID"
region = "global"

client = AnthropicVertex(project_id=project_id, region=region)
```

Some code uses a multi-region or regional endpoint instead. For such code, a migration to Claude Models on Google Cloud (Anthropic managed), the offering that Anthropic runs, includes checking which location the new offering uses.